**External key creation and validation, with their Console equivalents**

Creating an external key and validating an external key are the first two Admin API operations in customer-managed encryption key (CMEK) setup on Claude Platform. Each has a counterpart in the Claude Console:

| Admin API operation | Claude Console action |
|---|---|
| Create the external key | **Add key** |
| Validate the external key | **Verify** |

The operation on the left does the same thing as the action on the right.